In some math-proof siege runs, proved partial results may not be left to the "Other routes" section of `proof.md`. Each PROVED reduction, reformulation or special case that bears on the goal goes into the body in full, most general first, and "Other routes" keeps only what was sketched or not pursued. This applies when the post-round stage is the FULL tail and the final round number R satisfies R ≥ ESC_ROUND, the round from which larger waves may be sent. The text arrives through `{PARTIALS_FIN}` in the FINALIZE BRIEF of `/math-proof:siege`, a placeholder left empty in the SHORT tail and whenever R < ESC_ROUND.